# Questions and Answers: Copied Work on a Hosting Service

These answers follow the copyright mode of the `infringement-triage` skill in Anthropic's ip-legal plugin (`anthropics/claude-for-legal`). The skill flags issues for an attorney and does not conclude.

**Our registration application is pending. Can we file an infringement action in US federal court?**
17 U.S.C. § 411 requires registration, or preregistration, before filing. Under *Fourth Estate Public Benefit Corp. v. Wall-Street.com, LLC*, 586 U.S. 296 (2019), a registration counts when it has actually issued and not when it has merely been applied for. The skill tells Claude to flag registration status and, for unregistered works, the practical bar on filing.

**We cannot show that the uploader ever saw our work. Is copying unprovable?**
Not necessarily. One route does depend on access: the defendant had access and the two works share features probative of copying. A second route, striking similarity, works without proof of access if the similarity is so striking that independent creation is unlikely.

**Is the service that hosts the upload protected?**
That depends on the DMCA safe harbor in 17 U.S.C. § 512(c), which concerns a service provider hosting user content. The provider needs a designated agent, a notice-and-takedown procedure and a repeat-infringer policy. It must lack both actual and red-flag knowledge, and it must receive no financial benefit attributable to infringement it could control. On valid notice, takedown must be expeditious.

**What if the service itself did the copying?**
Direct infringement by the service provider falls outside the safe harbor.